Checkpoint first, events second, state last: that order describes a scheduled pass over Anthropic's Access Transparency transparency log (beta). The newest signed checkpoint is accepted only after its signature and origin line verify, and it must then be shown to extend the previously saved one append-only. Events from the Activity Feed come next. Their leaves are rebuilt and tested with inclusion proofs, and any event seen before is matched against its earlier record. The pass ends by writing the checkpoint and progress to the `--state` file. All of this is one `axt-verify run`.